Nina returns to a Claude Code task and finds her whole conversation with Claude restored, but the long test run that had been going in the background has vanished. This is how a cloud session behaves after it stops for inactivity. The session runs in a cloud VM, and that VM is reclaimed once the session has been inactive for a period. Conversation history is recovered on reopening, while any background work still running at the time of the stop is lost.